Customer issuer URLs, which identify the organizations that run agents in Claude Managed Agents, always have to begin with `https://identity.anthropic.com/issuers/`. One example is `https://identity.anthropic.com/issuers/iss_abcdefghijklmnopqrstuv`. An authorization server operator accepting workload authorization grants (beta, by request) checks this prefix during setup and obtains the URL from the customer only through a channel where the customer's identity can be confirmed.